# Proposal log: latency ideas for a Claude API order desk agent

The agent handles wholesale orders around the clock with steady traffic. It compacts long conversations and calls inventory, shipping and billing tools. Four proposals were reviewed.

**Keep-alives for the prompt cache: declined.** Keep-alives, pre-warming and a longer cache duration exist for the first request that follows a quiet period. This service has no quiet periods, so we would pay for them (each is billed) and gain nothing. A short prefix would rule them out as well.

**Message threads: declined.** The symptom matches, because a growing conversation goes up again on every call, and threads would sit on top of the caching we already have. However, threads don't fit workloads that need compaction or context editing, and ours needs compaction. Single-call tasks and code that rewrites history are the other exclusions.

**Concurrent tool calls: accepted in part.** Inventory and shipping lookups are independent and read-only, so they will run together, each starting as it finishes streaming, with repeats cached and timeouts added. Billing writes have side effects and a fixed order, so they stay sequential. The unit converter is near-instant and is left alone. Our custom freight-quote tool takes minutes, which makes it a candidate for async tools, provided its output is handled safely.

**Hedged requests: deferred until diagnosed.** A hedge launches a second attempt when a task reaches a deadline, and every such task pays for that attempt. It answers variance. We don't yet know why a few orders run far slower than the rest. If the cause is long work, limits and signals fit, and a stop that fires costs an answer. If it is stalls, we should examine retry settings and rate-limit headroom, and move compaction off the user's path.